For Claude on Microsoft Foundry, a Maven project that already depends on `anthropic-java` declares a second dependency from the Anthropic Java SDK, with the same version number as the first:

```xml
<dependency>
    <groupId>com.anthropic</groupId>
    <artifactId>anthropic-java-foundry</artifactId>
    <version>3.27.0</version>
</dependency>
```

That artifact supplies the backend for the platform, which the application passes to `.backend()` on `AnthropicOkHttpClient.builder()`. The class is named `FoundryBackend`, and an instance comes from either `FoundryBackend.builder()` or `FoundryBackend.fromEnv()`.